**How to Run Data Collection in the earnings-analysis Skill**

The earnings-analysis skill, in the earnings-reviewer plugin of Anthropic's anthropics/financial-services repository, builds a quarterly earnings update report in 5 phases. Phase 1 is Data Collection, which is allotted 30-60 minutes.

The phase opens with the warning "TRAINING DATA IS OUTDATED". The skill names a common mistake: using old earnings calls from training data instead of searching for the latest earnings. To prevent it, Claude is told to finish four steps, in order, before starting.

1. Check today's date and write it down.
2. Run a web search for "[Company] latest earnings results".
3. Confirm that the earnings release falls within the last 3 months.
4. Verify that the date of the call transcript matches the release date.

If the dates do not match, or if they are more than 3 months old, the instruction is to search again.

Every earnings update must later cite a fixed list of materials, each with particular details:

- The earnings release needs its date and URL.
- The 10-Q, the company's quarterly SEC filing, needs its filing date and a link to EDGAR, the SEC's filing system.
- The earnings call transcript needs its date.
- The investor presentation or supplemental materials are cited if they are available.
- The source of consensus estimates, such as Bloomberg or FactSet, needs a date.
- Prior guidance comes from the previous quarter's materials.

Detailed search procedures and verification steps for this phase are kept in the skill's file `references/workflow.md`.